Yardi Matrix, a real estate market intelligence plugin in the Claude marketplace, includes three risk and loan tools. Its listing says the plugin can surface distressed assets and search properties by risk profile, and these three names appear consecutively in its list of tools:

```
find_distressed_assets
calculate_risk_scores
loan_maturity_analysis
```